Per-request logging of `response.usage` counts as a free win in Claude API cost optimization, meaning a change that does not lower output quality. If an application has no such logging yet, adding it is one of the changes that the optimization should deliver. The rest of the work does not wait for it. Until logs exist, spend is estimated by reading the code that builds the requests, and the analysis proceeds on that estimate.